**Worked problem: consolidating five desktop agents onto one AWS platform**

*Problem.* A company runs five agents on the Claude API, each using the computer use tool to operate desktop software. Their models are Claude Mythos 5.1, Claude Opus 4.7, Claude Opus 4.6, Claude Opus 4.5 and Claude Sonnet 4.6. Which AWS platform takes all five without a model change?

*Amazon Bedrock.* It lists Mythos 5.1 (alongside Mythos 5) and Opus 4.7 in beta. Opus 4.6, Opus 4.5 and Sonnet 4.6 are not listed. Score: two of five.

*Claude Platform on AWS.* All four older models are listed in beta, but no Mythos model is. Score: four of five.

*Amazon Bedrock (bedrock-runtime).* It lists Mythos 5.1 (alongside Mythos 5.2) and all four older models in beta. Score: five of five.

*Answer.* Amazon Bedrock (bedrock-runtime). The Opus 4.7, Opus 4.6, Opus 4.5 and Sonnet 4.6 agents stay in beta and still need `computer-use-2025-11-24`. With the InvokeModel API, the value goes in the request body instead of a header:

```json
{"anthropic_beta": ["computer-use-2025-11-24"]}
```

*Variation 1.* If the Mythos agent ran Claude Mythos 5, no AWS platform would hold all five, because bedrock-runtime does not list Mythos 5.

*Variation 2.* Outside AWS, both Google Cloud offerings and Microsoft Foundry (hosted on Anthropic) match the Claude API: they list Mythos 5.2, 5.1 and 5 and the four beta models. Microsoft Foundry (hosted on Azure) lists none of the five.

*Caution.* Claude Opus 4.5 is deprecated on Anthropic-operated platforms, and partner-operated platforms set their own retirement schedules.